**I treat every 403 from the Claude API's organization endpoints as a generic failure. Is there a specific 403 code I should match on when deleting an external key config?**

Yes. The Delete External Key endpoint (`DELETE /v1/organizations/external_keys/{external_key_id}`, beta organization API) can fail with the error code `sandbox_egress_restricted`, which is returned with HTTP status 403. To detect it, check the value of `error.details.error_code` in the response body rather than relying on the status alone.

It is one of two codes specific to this endpoint; the other, `external_key_in_workspace_policy`, uses HTTP status 400. The call can also return the general HTTP errors that any Claude API method can return, so keep a fallback for those.